Service manuals for a heating installer's technicians are generated by Claude Fable 5.1 at `xhigh` effort. The developer pasted Anthropic's long-output note at the end of each user message, then noticed in the logs that a bracketed word was being sent to the model unchanged.

That word, `[max_tokens]`, is a placeholder. It must be swapped for the `max_tokens` value that the request really sets. With a request at 64,000, the first paragraph of the note becomes:

```text
Everything produced in one reply, including any reasoning or drafting done before the reply, counts toward a single limit of about 64,000 tokens. If that limit is reached before the reply is finished, the person receives a cut-off response and has to start over. Composing an entire output or deliverable in full as reasoning and then again as a reply would double the length of the turn without improving the result, so don't do that.
```

The number tells Claude Fable 5.1 how large the budget shared by reasoning, drafting and reply is, and the text spells out what running out costs the technician: a truncated manual and a restart.